A support lead at an appliance retailer wants the labels agents pick at the end of a call to be managed from an internal admin page instead of by hand. In the Zoom Contact Center API these are handled under the Dispositions tag, which the Zoom plugin's endpoint inventory counts at 10 operations covering both dispositions and disposition sets. Five of them work on dispositions directly:

```
GET    /contact_center/dispositions                  listDispositions
POST   /contact_center/dispositions                  createDisposition
GET    /contact_center/dispositions/{dispositionId}  getDisposition
PATCH  /contact_center/dispositions/{dispositionId}  updateDisposition
DELETE /contact_center/dispositions/{dispositionId}  deleteDisposition
```

The admin page would load its table with the GET on the collection, add entries with POST, and pass a `{dispositionId}` whenever someone views, edits or deletes one.